**Just extracted the self-hosted Claude Managed Agents archive to run on Docker Compose. How do I turn on debug logging and know it took?**

Open `compose.config.yaml`, which sits next to `docker-compose.yml` in the extracted archive and holds the server's settings. Set the log level there:

```yaml
logging:
  level: debug
```

The edit does nothing until the server restarts. From the directory that holds the file, run these two commands:

```bash
docker compose restart cma-server
docker compose ps cma-server
```

The second command is the real test. `docker compose restart` succeeds even when the server can't start with the new settings, so a clean exit proves little. Look for `healthy` in the `ps` output before you treat the change as live.